# Quick Probes Compared with the Decision Tree in the Zoom Meeting SDK Linux Runbook

The "Meeting SDK Linux 5-Minute Preflight Runbook" offers two diagnostic tools that work in opposite directions. The file is `skills/meeting-sdk/linux/RUNBOOK.md` in the Zoom plugin, found under `partner-built/zoom-plugin` in Anthropic's knowledge-work-plugins GitHub repository. It is intended for use before deep debugging. The skill's entrypoint is `SKILL.md`, and the runbook is a recommended convention that the skill does not require.

Quick probes describe what a healthy integration does. The fast decision tree begins from a failure and names what probably caused it.

| Stage | Quick probe (expected result) | Decision tree (symptom and causes) |
|---|---|---|
| Authentication | Init/auth succeeds before a join/start attempt | 401 or signature errors: backend signature claims, time skew or an app credentials mismatch |
| Joining | The join/start flow completes once on the target platform without stale state | UI loads but cannot join: wrong role, ZAK or password field, or invalid meeting data |

A ZAK is the credential that the runbook associates with host start flows. Time skew means that clocks disagree about the current time.

The two failure rows differ in where they send the developer. A 401 leads toward the signature that the backend produced, the clock and the app's credentials. A loaded interface that cannot enter the meeting leads toward the values supplied for that join, namely the role, the ZAK, the password field and the meeting data.

A third probe covers media: the core controls for audio, video and share should respond to expected events.